Santiago left a pull request under Claude's watch overnight. By morning a teammate had merged a large change into the base branch, GitHub showed a merge conflict on his PR, and Claude had done nothing about it. He suspects the monitoring broke.

This is a known limit of auto-fix, the Claude Code cloud feature that responds to CI failures and review comments on a pull request. Auto-fix works from GitHub events, and GitHub emits no webhook when the base branch advances and creates a merge conflict. With no event to act on, auto-fix can't react to conflicts by itself.

The remedy takes one message. Santiago opens the session and asks Claude to rebase:

```text
Rebase this branch onto the base branch and resolve the conflict.
```